**How do I get Claude to check its own results?**

*New to agents here. Where do I tell Claude that it should look at what it produced?*

Put the instructions in the agent's system prompt. Developers can guide Claude to perform environment inspection, which means observing the environment to understand the results of its actions, by writing the inspection steps there. For an agent that creates videos, the system prompt might tell Claude to generate timestamped caption files with whisper.cpp to verify dialog placement, to extract screenshots with FFmpeg to confirm visual quality, and to check file sizes and formats before attempting uploads. Each instruction names something concrete for Claude to examine.